**Correct result, excessive cost in Claude Code**

Sometimes nothing is wrong with what Claude Code delivered, yet getting there took too long, consumed too many tokens, or interrupted the user with too many permission prompts for a task of that size. Since Claude got the task right, this is a different problem from wrong or unfinished output. The fitting response is to change a default.